**Showing text as it arrives**

Visitors to Nadia's recipe site stare at a spinner until Claude's whole answer is ready. She wants the words to appear progressively, and she also needs the complete message afterwards to save it.

Setting `stream` to `true` in the beta Messages API streams the response incrementally using server-sent events:

```json
{"stream": true}
```

With that setting, the SDKs return a raw event stream, which leaves the job of assembling the events to her code. Nadia's backend is written in Python, so she has an easier route. In the TypeScript, Python and Ruby SDKs, the recommended way to stream is `messages.stream()`. It sets `stream` for her and accumulates the events into the final message, which is the version she stores.